**HR Plugin (`human-resources`)**

The HR Plugin is a people operations plugin that Anthropic publishes in its `anthropics/knowledge-work-plugins` GitHub repository, under the name `human-resources`. It is designed primarily for Cowork, Anthropic's agentic desktop application, though it also works in Claude Code. Its README names five areas where it helps: recruiting, onboarding, performance management, policy guidance and compensation analysis. A plugin in this repository bundles skills, connectors, slash commands and sub-agents for one job function, which in this case is HR.